`{metric_id: number}` is the shape that the claude-api skill's eval report expects for `grade`, the field in which an eval runner records how each result scored. It is a dict whose keys are metric ids and whose values are numbers. The report displays scores only from that form. Anything else appears as dashes in the metric columns of the full viewer's Eval table, or as a blank per-variant column in the lite report.